**How an MCP server asks for information during a task**

A server running a task sometimes needs something from the client, such as an elicitation answer from the user. It splits the message across two calls. When the client polls status with `tasks/get`, the server is permitted (MAY) to say the task is waiting. When the client then calls `tasks/result` on that waiting task, the server is required (MUST) to list what it needs in `inputRequests`. The waiting state is named `input_required`, and these rules come from the persistent, Tasks-based workflow of Model Context Protocol SEP-2322, Multi Round-Trip Requests (created 2026-02-03), a Final proposal kept as a historical record.